`tool_choice={"type": "auto"}` takes over from `tool_choice={"type": "tool", "name": "get_weather"}` when Python code moves to Claude Opus 5.6, which returns a 400 error for the forced form. The prompt now names the tool, and strict tool use is switched on:

```python
client.messages.create(
    model="claude-opus-5-6",
    max_tokens=1024,
    tools=[{**tool, "strict": True} for tool in tools],
    tool_choice={"type": "auto"},
    messages=[
        {
            "role": "user",
            "content": "What is the weather in Paris? Use the get_weather tool.",
        }
    ],
)
```

The list comprehension marks all tools strict. Production code should limit `strict: true` to custom tools whose `input_schema` fits the JSON Schema limitations.